**One delegate, self copies, and a pinned workflow agent**

Three permissions describe this Claude Managed Agents (beta) setup: delegate to one saved agent, delegate to copies of itself, and let workflows use version 2 of a different agent. Nothing unlisted may run. A bare ID string, a `self` entry, and a versioned reference express the permissions, and disabling `inline_agents` twice excludes the rest. The result is this `multiagent` block, whose type is unavailable on Amazon Bedrock:

```json
{
  "multiagent": {
    "type": "multiagent_20261001",
    "subagents": {
      "type": "enabled",
      "inline_agents": { "type": "disabled" },
      "predefined_agents": ["agent_01J8XkN5uT3vHpLqRfWdY2", { "type": "self" }]
    },
    "workflows": {
      "type": "enabled",
      "inline_agents": { "type": "disabled" },
      "predefined_agents": [
        { "type": "agent", "id": "agent_01Lm4cV8yQ2tNs7XbKdR5h", "version": 2 }
      ]
    }
  }
}
```